**"See the script" versus "run the script": same thing to Claude, surely?**

They ask for different things, and an Agent Skill's instructions should leave no doubt about which one you want. A bundled script can be treated in two ways: Claude executes it, or Claude reads it as reference material. Compare these two lines about one file:

```markdown
Run `analyze_form.py` to extract fields
See `analyze_form.py` for the field extraction algorithm
```

The first wording calls for execution. The second sends Claude to read the code. Reading as reference is intended for complex logic, like the extraction algorithm in that second line. Most utility scripts are better executed, because that route is more reliable and efficient, so check that each mention of a script uses the verb that matches your intent.